**Q: My parser was built on the idea of one tool request per reply, which I thought was how the Claude API behaves out of the box. Still true?**

That assumption will break. On models that support parallel tool use, such as `claude-opus-5-6`, Claude may request several tools in a single response by default, with nothing extra set in the request. Such a response ends with a `stop_reason` of `tool_use`, and its one assistant turn can hold multiple `tool_use` blocks, each describing a separate call. Your parser should therefore collect all of those blocks and answer each with its own `tool_result`, together in the next user message. If your application truly depends on one call at a time, parallel tool use can be disabled.